**Setting up the Claude Console app in Google Admin for Claude Models on Google Cloud (Anthropic managed). Trusted looks like the least hassle, so can I just go with that?**

Treat **Trusted** as the last resort. It lets the app access all Google services, restricted and unrestricted alike. The Claude Console itself requests only `openid`, `email` and `https://www.googleapis.com/auth/claude.api`, but **Trusted** doesn't hold it to those. **Access to Google data** has two narrower choices. **Limited** allows only unrestricted Google services and fits an organization that doesn't restrict any Google services. **Specific Google data** confines the app to the scopes you specify, which must include all three above. Pick **Trusted** only when you can use neither.